The report skeleton for a preserved-thinking migration on the Claude API fixes the order of eight sections. Preserved thinking, on models such as Claude Fable 5.2, ties each `thinking` block to the conversation that produced it, and the migration repairs edits that break that tie. The sections are:

1. Scope, traffic classes, platform and model, enforcement status, quality bar
2. Baseline
3. Causes found
4. Changes
5. Causes measured and decided
6. Reasoning lost by routing
7. Production setting, CI replay, alert
8. Next step or approvals needed

Only this order and the required table columns are fixed; the rest is flexible.